Students in every tier read one shared grade-level text, never a substitute; the whole lesson is differentiated, covering all its phases and the exit ticket; and the three tiers are below, at and above grade level. These choices take effect without comment whenever a teacher has left them unspecified. They are the silent defaults that rule R8, "Scope and defaults," sets for Claude in the English language arts reference file (`references/ela.md`) of Anthropic's `k12-lesson-differentiation` skill.